**`workspace.host_paths` and `terminal.type` in Cowork events**

`workspace.host_paths` and `terminal.type` are two of the standard attributes on Cowork's OpenTelemetry events, which Team and Enterprise organizations can export to their own collector. `workspace.host_paths` is a string array, and it lists the paths of the folders that the user connected to the task. `terminal.type` reports the terminal type, and its value for Cowork is `non-interactive`.